For headless work on Linux, Zoom offers one official sample in its Meeting SDK group and one in its Video SDK group, as catalogued by the Zoom plugin in Anthropic's knowledge-work-plugins repository. Capturing raw data on headless Linux with the Video SDK is shown in `videosdk-linux-raw-recording-sample`. Running a headless Linux bot with Docker on the Meeting SDK is shown in `meetingsdk-headless-linux-sample`.